After editing her Claude Code mod, a mobile developer notices it still works the old way and sees `reload failed, the previous version stays loaded: <reason>`. Her instinct is to force everything to reload and hope the edit takes. That would be a mistake here. The line means the mod is still running its last working version, but that fallback lasts only until Claude Code next reloads all plugins, as it does when she runs `/reload-plugins`. If her change still fails to load at that point, the last working version unloads as well. The safer order is to fix whatever the reason names and save the file first, then confirm with the `reloaded` line that the change loaded.